**How to complete one part of "Ship Your First Managed Agent" as the coding agent**

The "Ship Your First Managed Agent" workshop, in Anthropic's anthropics/cwc-workshops repository, has a coding agent fill in `agent.py`. That file contains stub functions that `raise NotImplementedError`, grouped into four parts. The workshop's AGENTS.md gives these steps for a requested part.

1. **Read the stub comments for that part.** They supply the exact call shapes and the values that cannot be looked up: model constants, mount paths and the beta header. Use them as written. The workshop was tested with `anthropic==0.116.0`; if a call shape in a comment disagrees with a newer SDK, say so instead of guessing.

2. **Implement only that part's functions.** Also make the small additions that the comments name in earlier functions, which are the roster in `setup_agent()`, the memory resources in `start_session()` and the second skill. Edit `agent.py` only, apart from the optional-change files when the learner asks for them. Leave `provided.py`, `state.py`, `check.py` and `cleanup.py` alone, since they are fixed. Do not open `solutions/`, which is the answer key; work from the stub comments and the installed `anthropic` package.

3. **Run the check without being asked.**

   ```
   python check.py --part N
   ```

   The script drives the live API and prints PASS or FAIL per part. Fix what fails and run it again until it passes.

4. **Explain the work in three short bullets.** Cover what changed, which Claude Managed Agents concept it uses, and where to see it in the dashboard.